**Q: I came across something called the Data Agent Kit Starter Pack on claude.com. What is it, and who is it meant for?**

Data Agent Kit Starter Pack is a plugin listed in the Claude marketplace on claude.com. It provides a specialized suite of skills for people who do data work on Google Cloud, and its listing names two audiences: data engineers and database practitioners.

The focus on Google Cloud runs through the whole description. The listing says the skills help architect data pipelines, transform data with dbt, write Spark and BigQuery SQL notebooks, and orchestrate end-to-end workflows across Google Cloud's data ecosystem. A data engineer who builds pipelines on Google Cloud is the kind of user the plugin describes.